How a Claude Code fleet signs in determines how its `availableModels` model allowlist should be delivered. Where machines authenticate with API keys, whether set directly or produced by an `apiKeyHelper` script, the list belongs in MDM or managed settings files. Delivery from the admin console depends on the session presenting an eligible login to the organization, or an OAuth token issued for that organization, when it fetches its settings. That console route is known as server-managed settings.